**Does strict mode allow a lookbehind? I know lookaheads are out.**

*My tool has `strict: true` and a filename `pattern` that rejects `.tmp` endings:*

```
^.+(?<!\.tmp)$
```

Lookbehinds are out as well. In a strict tool on the Claude API, a `pattern` containing a lookahead, a lookbehind, or a syntax error makes the request fail with `Invalid regex in pattern field: ...`, where `...` is text that varies.

The `(?<!\.tmp)` part is a lookbehind, so remove it. If the error persists with no lookahead or lookbehind left, check the expression for syntax errors and correct them.